A backend developer has a working prototype of an AI assistant that calls her company's tools by itself, and her manager asks what it would take to run it for real with limits and a record of its actions. Anthropic and Google Cloud address this in their webinar "Claude on Google Cloud: Monitoring and Securing Agents at Scale", which covers a production approach in three parts. Claude agents are built with Anthropic's Claude Agent SDK. Guardrails are applied at every tool call the agent makes. Traces and audit events are sent into Google Cloud Observability. Together these parts are the session's answer to two questions for security and IT teams: how to enforce what an agent may do, and how to trace and audit what it did. The webinar is available on demand as a pre-recorded rebroadcast of a June 24 session.